**Finding emailed Claude receipts**

Tunde works as a civil engineer and needs proof of last month's Claude Max payment for an expense claim. He has his mailbox open and would prefer not to sign in to Claude just to fetch one document.

The invoice has already been sent to him. For Claude Pro, Max, and Ultra subscriptions purchased on the web, every invoice is emailed automatically to the billing email address. To locate earlier ones, Tunde searches the inbox of that address for the subject line "Your receipt from Anthropic."

The same invoices can also be opened inside Claude, in the Invoices section of Settings > Billing. None of this covers subscriptions made through Claude for iOS or Claude for Android, whose receipts are handled through the Apple App Store or Google Play account.